Jonas maintains an internal design-system library and is tired of chores: lint errors, generated docs that drift out of date, small review comments that sit for days. He has considered giving a bot a token that commits fixes straight to main.

Claude Code can do these jobs in the CI/CD pipeline without that shortcut. Once read-only steps such as build triage are running, the AI-native SDLC playbook adds write steps: fixing lint, updating generated docs, and addressing review comments through `@claude` mentions. These steps sit behind the gates the team already has. With branch protection on, whatever the agent writes shows up as a pull request, and the agent has no route for pushing to main.

Jonas drops the direct-commit idea, keeps branch protection enabled and receives Claude Code's fixes as PRs.